**The link button and the text around it**

The link button starts Linked billing (Claude Platform OAuth, beta) from inside your product, and what surrounds it helps customers connect the intended accounts. Beside it, display which account in your product is about to be linked. Ask the customer to check the Claude account that the approval page displays. Also state who is able to approve: a person holding the Admin or Billing role in the customer's Claude organization. Put these messages in place before real customers start linking.